An operations director at a consulting firm wrote a careful wiki page on how staff should work with Claude. Almost nobody reads it, and the same habits keep repeating across teams.

Claude Enterprise offers organization instructions for this. They let an admin inject standing guidance into every Claude conversation across the organization. In effect, Claude gets a system prompt, meaning background direction it follows throughout a conversation, that reflects the firm's norms, best practices and guardrails.

The advantage over the wiki is where the guidance appears. It shows up in the product at the moment of use, rather than in documentation that users have to go and find, so it shifts behavior without adding friction. The director asks the firm's Claude Enterprise admin to turn the wiki's key points into organization instructions.